`"US"` and `"America/Los_Angeles"` show the formats that Claude Managed Agents expects when a search tool is given an approximate location. The country is two uppercase letters from ISO 3166-1, and the time zone follows IANA naming. `city` and `region` are available too. Each field is optional on its own, but `"type": "approximate"` with none of them is not enough. The object is the value of `user_location` on the `web_search` entry in `configs`.

```json
{ "type": "approximate", "country": "US", "timezone": "America/Los_Angeles" }
```